No visit date comes back in either Organization or Contact results, which is why a web visit is described as having happened "in the window" (the period being reported) instead of on a given day. Accounts that viewed pricing, docs, security or integrations pages are found through `groupWebVisitLastSeen` combined with `groupWebVisitPagesViewed`. New contacts engaging at those watched accounts are found through `memberLastActivity` or `memberWebVisitLastSeen`, with `recentActivities` supplying dated activity. Both queries are defined in Step 1 of the Common Room plugin's `watchlist` skill.